# API keys on Claude Platform

Code that calls Claude through the Claude API usually proves its right to do so with a secret string called a Developer API key. Keys of this kind are created in the Claude Console, the web interface at platform.claude.com.

Claude Platform offers two kinds of API key, and they do different jobs:

| Kind of key | What it does |
|---|---|
| Developer API key | Calls Claude |
| Admin API key | Manages an organization |

An application that sends requests to Claude and authenticates with a key therefore needs the Developer kind. A script whose purpose is to administer the organization calls for an Admin API key.

Two situations change this picture. First, a key is not the only way to authenticate to the Claude API. Some authentication methods use no key at all, so a developer might never need to create one. Second, the Console procedure for creating a Developer API key belongs to the Claude API itself. A team that reaches Claude through a cloud platform authenticates by following that platform's own steps.

When a Developer API key is the right choice, it reaches the code through an environment variable named `ANTHROPIC_API_KEY`. Both the Claude SDK and the CLI pick up that variable automatically. This command sets it for the shell session that is currently open:

```bash
export ANTHROPIC_API_KEY="sk-ant-..."
```

The `sk-ant-...` text stands in for the full key copied from the Console.